**How to read an organization's Security posture results with cURL**

The Compliance API has an endpoint that reports the current state of most of an organization's security controls. It evaluates the controls when your request arrives, and the response's `evaluated_at` field records that moment as an RFC 3339 time in UTC.

1. Get a Compliance Access Key that covers the organization you want to read. The key must hold either the `read:compliance_org_data` scope or the `read:org_audit` scope. A key created for the parent organization can name any of its linked organizations; a key for a single organization works only for that one.
2. Find the organization's `uuid` with the Compliance API's List organizations endpoint. That value goes in the path as `organization_id`. Anything other than the `uuid` of a linked organization produces a 404.
3. Send a `GET` request to `/v1/compliance/organizations/{organization_id}/security_posture`, with the key in `x-api-key` and the required `anthropic-version` header:

```bash
curl --fail-with-body -sS \
  "https://api.anthropic.com/v1/compliance/organizations/91012d09-e48b-438e-a489-1bebfd8fa6f9/security_posture" \
  -H "x-api-key: $ANTHROPIC_COMPLIANCE_ACCESS_KEY" \
  -H "anthropic-version: 2026-10-21"
```

One call returns the results for one organization, all in a single response with no pagination. To cover several linked organizations, repeat the call once per `uuid`. There is no narrower path for one control or for a summary, so if you need only the `sso_enabled` control, fetch the whole response and pick that entry out of the `controls` array yourself.